A developer of a game-modding assistant wrote a quick test script. It keeps one long Claude conversation going, lowers how hard the model works halfway through, and logs the cost of each turn. The numbers after the switch look odd.

The script changes the top-level `effort` setting mid-session. Effort governs how much thinking, tool calling, and self-verification a Claude model does. Changing top-level effort during a session invalidates the prompt cache, the mechanism that cuts the cost of repeated context. The logged costs then reflect the lost cache as well as the effort level, which distorts the comparison.

The fix is to give every level a separate session. She picks two or three levels, starts a fresh session for each, holds effort fixed for the whole session, and runs the same sample of modding requests through each one. Accuracy and cost per task can then be compared across sessions.